Ploy, the AI marketing platform listed as a plugin in the Claude marketplace, claims to improve how visible a website is in two places. One is search engines, and the other is AI answers. Its listing puts both in a single capability: "Improve your website’s visibility in search engines and AI answers." Growing traffic is also one of the general purposes that the listing gives for using Ploy in Claude.